Routines in Claude Code were introduced by Anthropic on April 14, 2026, in research preview. The announcement, titled "Introducing routines in Claude Code," described them as repeatable automations that work a backlog, review pull requests (PRs) and respond to events in the cloud. Each routine is configured once and then runs on a schedule, from an API call, or in response to an event.